While listing contracts ahead of a rollout, the platform lead at a furniture manufacturer finds that the company holds a Business Associate Agreement (BAA) with Anthropic. She assumes it shuts the team's internal parts-catalog assistant out of the workspace protections she wanted to try on Claude Platform on AWS.

Those protections are Enterprise Frontier Safeguards (EFS), a beta that is turned on per workspace, and on Claude Platform on AWS a BAA alone is no obstacle. The setting to check is HIPAA readiness: an organization with it turned on can't get EFS.

Two cautions remain. EFS isn't a HIPAA-eligible service and isn't covered under the BAA, so protected health information (PHI) must never go to an EFS workspace. If the company also has Legacy Zero Data Retention (ZDR), it should use EFS in a new organization.